**A teammate told me `openURL` is deprecated for Zoom Virtual Agent on iOS and that we shouldn't treat it as our main way of opening links. Is that right?**

Your teammate has it right. The `virtual-agent/ios` skill in the partner-built Zoom plugin (Anthropic's knowledge-work-plugins repository) calls the `openURL` command deprecated, and one of its hard guardrails reads: "Keep deprecated `openURL` command support as fallback only."

The skill does not tell you to remove the support. It limits that support to a fallback role. For link handling, the skill's integration model has the app handle URL behavior in navigation delegates, sending a link in-app, to `SFSafariViewController`, or to the system browser.